The team behind a pub-quiz hosting bot maintains a hand-written table of which Claude models should receive the `block_binding` object, a request field used with preserved thinking. Each new model in the route prompts another round of guessing.

The table is keyed on the wrong thing. The Claude API accepts `block_binding` wherever the request's `thinking` type allows it. On every model that runs the check on replayed thinking blocks, the type that allows it is `adaptive`.

So the quiz bot should look at the `thinking` setting that it sends. For models that run the check, use `adaptive` thinking and leave `block_binding` and the beta header in place when the conversation changes models. Each model in the route still needs a `thinking` setting that it accepts; a rejected one returns a request-validation 400 whose text names the field.